The wait tool's declaration consists of a `type` and a `name`, and nothing more. It goes in the `tools` array of a Messages API request, beside custom tools such as `run_tests`:

```json
"tools": [
  {
    "name": "run_tests",
    "description": "Run the test suite of one package. A run takes minutes.",
    "input_schema": { "type": "object", "properties": { "package": { "type": "string" } }, "required": ["package"] }
  },
  { "type": "wait_20261101", "name": "wait" }
]
```

Async tools require this entry. On a model older than Claude Opus 4.8, a request with the wait tool returns a 400 error.